`modernize-verify`, in the Code Modernization plugin for Claude Code, deletes build output and reruns the full test suite from clean. It takes the counts from the test runner's own result files or a saved log, and a count the command merely typed in does not count. A run that executed no tests, or skipped them, is a failure. The command also confirms that the legacy code is untouched by checking file times, without running anything inside the analyzed tree.